**Q: Checking my understanding of the anthropic-sdk-rust release rules: with several packages, if I merge a change under `skip-changelog`, it might not ship in the next release?**

That's right. The rule in the repository's CLAUDE.md applies where PRs add changelog entries and `.version-manifest.json` lists several packages. In that setup, each package has its own `CHANGELOG.md` and its own `.changelog/` directory, and a PR adds an entry to every package it changes.

A release leaves out any package whose `.changelog/` holds no file. A change merged with the `skip-changelog` label, which stands in for an entry, therefore ships only once another change has added an entry for that package.